**`/bg`, `←←` and `←`: background session changes in Claude Code 2.1.141**

`/bg` and `←←` launch background agents in Claude Code. In version 2.1.141 (May 13, 2026), agents started either way began preserving the current permission mode, where before they had reverted to default. The release also dealt with leftovers from `←`: background sessions that were empty and idle were retired automatically by the daemon after 5 minutes.